When an existing integration successfully retrieves an MCP tunnel through `GET /v1/organizations/tunnels/{tunnel_id}` on Anthropic's Admin API, the reply is one JSON object. In the sample HTTP 200 body, that object holds `id`, `display_name`, `domain`, `type` and `workspace_id`, along with the timestamps `created_at` and `archived_at`. Its type is named `BetaOrganizationTunnel`. The endpoint that returns it, Get Tunnel, is deprecated and available only until the migration window has passed.